To be questioned about a problem statement and then receive a sectioned product requirements document (PRD), a product manager using Claude Cowork can run a skill already structured for that sequence. That skill is `/write-spec`. It arrives with the Product Management plugin, which includes other skills for writing specs too. Users who cannot get the plugin yet because their admin manages plugins can skip it and ask Cowork in a prompt to interview them and draft the PRD.